After moving its key-publishing service to a new hostname, a marine weather-alert company updated that service's config and left the SPIRE Server config alone. Its forecast writer reaches the Claude API through Workload Identity Federation (WIF) in `discovery` mode, presenting a JWT-SVID, the signed identity token that SPIRE issues.

Both files need the change. Anthropic checks a JWT-SVID by matching its `iss` claim against a registered federation issuer, then fetches the JSON Web Key Set (JWKS) from that issuer's discovery document. The `iss` value comes from `jwt_issuer` on SPIRE Server. The host serving the discovery document and JWKS comes from the `domains` list of the OIDC Discovery Provider. These must agree on one URL, which is also the URL registered with Anthropic.

```text
# server.conf
jwt_issuer = "https://oidc-discovery.prod.example.com"

# oidc-discovery-provider.conf
domains = ["oidc-discovery.prod.example.com"]
```